**I thought RAINN only used Claude for writing code. Is that all it does there?**

The use goes beyond engineering: much of the operations of RAINN (the Rape, Abuse & Incest National Network) run on Claude. In Anthropic's customer Q&A, CTO William Bondurant said, "Claude is our connector." He explained that it lets RAINN run one suite, integrated with the applications it already uses, instead of a stack of separate solutions. Finance was one of his examples. That team works inside Excel, using connectors that Claude provides to RAINN's accounting and personnel management tools.